Polywhaler is a plugin listed in the Claude marketplace. It tracks the large trades, known as whale trades, behind prediction markets. After a user connects it, Claude can look up whale trades on Polymarket and Kalshi, see which wallets placed them, and read Polywhaler's own analysis of that trading flow. Its listing presents it as a way for Claude to research prediction market flow for the user.